**Q: Is there an admin switch to stop people installing Claude Desktop extensions straight from a folder? We're on a standard deployment, not third-party.**

Yes, use `developerModeEnabled`. Claude Desktop v2.37337.1 (2026-10-13) added this setting, which lets admins turn off Developer Mode and block installing extensions from a folder. Although it was announced with the third-party (3P) changes in that release, it is not limited to them: it also applies on standard deployments like yours. An organization with both kinds of deployment can use the same key for each.